Before a matter is recorded in Anthropic's ai-governance-legal plugin (claude-for-legal repository), several questions need answers. Who is the client, whether a represented party or, in-house, an internal business unit? Who is on the other side, possibly several counterparties? The matter also needs a type, a confidentiality level, 2–5 sentences of key facts, any overrides to the practice playbook specific to this matter, and the slugs that identify related matters. These answers are gathered in the intake interview started by `/ai-governance-legal:matter-workspace new <slug>`.